At a manufacturing firm, a .NET desktop tool for maintenance technicians and a Java service for parts inventory both need to send text to Claude. The .NET code is already written around the `IChatClient` interface, and the Java team composes its non-blocking work with `CompletableFuture`. Neither team wants to change style for one dependency.

Anthropic's official client SDKs for the Claude API match both conventions. The C# SDK is the `Anthropic` package on NuGet, latest version `13.25.0`. It targets .NET Standard 2.0+ and integrates with `IChatClient`, which suits the technicians' tool. The Java SDK is `com.anthropic:anthropic-java`, latest version `3.27.0`. It uses the builder pattern and offers async through `CompletableFuture`, which fits the inventory service. Each team adds the package for its language and gets a general-purpose Messages API client.